**I believed Entra ID sign-in to Foundry only worked with a client secret. Is that true for self-hosted Claude Managed Agents?**

A service principal with a client secret is only one of three options. With `ANTHROPIC_FOUNDRY_API_KEY` left unset, the server gets a Microsoft Entra ID token for one of these identities:

* A service principal, configured with `AZURE_TENANT_ID`, `AZURE_CLIENT_ID`, and `AZURE_CLIENT_SECRET`.
* A workload identity on Azure Kubernetes Service.
* A managed identity.

Whichever you choose, the identity needs an Azure role on the Microsoft Foundry resource that allows calls to its model deployments. If you install on Kubernetes, the server chart passes no Azure variables, so use workload identity there rather than the service principal variables.